Planning an expansion into a new country begins, in the employment-legal plugin of Anthropic's Claude for Legal, with the command `/employment-legal:expansion-kickoff`. Once an expansion project is under way, its status is brought up to date with a second command, `/employment-legal:expansion-update`. The kickoff and the update are both backed by the same skill, which is named international-expansion.